**Q: Two annoyances with Claude Code: resuming couldn't find a session where I'd added this folder as an extra directory, and my custom model names didn't show up behind our gateway. Were those ever addressed?**

A: Both were, in Claude Code 2.1.118. The `--continue` and `--resume` flags began finding sessions that had added the current directory via `/add-dir`, so such a session can be picked up from the added directory. In the same release, the `/model` picker began honoring the `ANTHROPIC_DEFAULT_*_MODEL_NAME` and `_DESCRIPTION` overrides when you use a custom `ANTHROPIC_BASE_URL` gateway.